**Q: Long-running agent task, and I'd like the events on screen and in a file while it's still working. Possible with the `ant` CLI?**

Yes. `ant beta:sessions:events stream` is the command for watching a Claude Managed Agents session as it runs. With `--format jsonl`, it writes each event to stdout as that event arrives. Because the output goes to stdout, an ordinary shell tool such as `tee` can show it and save a copy at the same time:

```bash
ant beta:sessions:events stream \
  --session-id session_01JZCh78XvmxJjiXVy3oSi7K \
  --format jsonl | tee events.jsonl
```

The value for `--session-id` is the `id` that `ant beta:sessions create` returned when the session was started.